**Am I right that Quantium deploys Claude-based agents through the big cloud providers' platforms?**

You are. Justin Spratt, Executive, AI Partnerships at Quantium, told Anthropic the firm had moved to building agents natively on hyperscaler platforms like Amazon Bedrock and Google Agent Platform, "where we hit a model garden and deploy Claude models from there." He called the choice partly pragmatic and gave two reasons. Enterprises default to whatever cloud they are already in, and the hyperscalers, meaning the large cloud providers, are putting real funding behind making agent workloads easy to spin up on their infrastructure.